Two mistakes slipped into the same commit at a tutoring marketplace. One added a `minimum` rule to a lesson-length field, and the Java build step flagged it straight away. The other misspelled a format and went unnoticed until a live request came back with an error:

```java
@Schema(format = "dtae")
public String lessonDate;
```

Both outcomes fit how the Claude Java SDK checks structured outputs, the feature that constrains Claude's JSON to a schema derived from a class. `outputConfig(Class<T>)` runs local validation without sending anything, and that check looks for unsupported constraint keywords. Constraint values are not validated locally. An unsupported `"format"` value might therefore pass and then cause a remote error when the Claude API validates the schema on receipt.

Correcting the annotation to `@Schema(format = "date")` fixes this field. A test that sends a real request covers value mistakes that local validation can miss.